A 600 MB file is too large to upload for reuse in Claude Messages API requests, because the ceiling for any one file is 500 MB. An organization whose files all fit under that ceiling still has a second number to watch: its stored files together can occupy up to 1 TB. Both figures are limits of the Files API on Claude Platform.